**Two moments when application code uses an MCP client**

The MCP client, the component that connects an application to an MCP server, is used at two key points in an application built around Claude. First, the application calls it to get the list of available tools to send to Claude. Second, the application calls it to execute a tool on the server when Claude requests one. The CLI code in the Claude Academy course "Claude with Amazon Bedrock" follows this pattern.